Sofia, a chief data officer at a retailer, has run several AI trials and wants outside advice from people who have done more than experiment themselves. She asks what one consultancy says it brings to clients.

Adam Driussi, Co-founder and CEO of Quantium, answered this in Anthropic's case study on Quantium's use of Claude. He said Claude had fundamentally changed how Quantium approaches complex problems, and that combining its analytical expertise with AI let its teams take on more ambitious challenges. Driussi said Quantium was now bringing these practical insights to its enterprise clients globally, with the aim of helping them "move beyond AI experimentation to create genuine competitive advantage." In his view, that advantage will determine which businesses thrive in the coming decade.